Resource references are the right form for two fields of an `anthropic_federation_rule` in the Anthropic Terraform provider: `issuer_id` and `target.service_account.service_account_id`. A reference tells Terraform that the rule depends on the issuer and the service account, so Terraform destroys the rule ahead of either one. Literal ID strings don't provide that ordering. It matters because the Claude API can't archive an issuer or service account that an unarchived rule refers to.

```hcl
issuer_id = anthropic_federation_issuer.github.id
target = {
  service_account = { service_account_id = anthropic_service_account.ci.id }
}
```